**I archived a memory store on Amazon Bedrock and its `updated_at` moved, even though I didn't edit anything. Why, and how does that differ from `archived_at`?**

Archiving sets that timestamp too. In the Claude API's beta List Memory Stores (Amazon Bedrock) response, `updated_at` is the time the memory store was last changed, and archiving the store also sets it, though only the first time.

`archived_at` is the field that tells you about archiving directly. It holds the time the store was archived, or null if it hasn't been. Both timestamps use the date-time format. To see archived stores in the list at all, pass `include_archived=true`, because that query parameter defaults to false.